**Workbench (Tines)**

Workbench is the universal AI copilot in Tines, a workflow orchestration and automation platform. Anthropic's case study says Claude Sonnet drives it, giving no version number. Workbench offers all the connectivity and workflow power of Tines inside a secure chat environment, so teams get a conversational interface through which they can reach the platform's full automation capabilities.